**The diff drawer**

The diff drawer is part of the full report viewer used in eval hill-climbing, where a Claude-powered app is changed and re-scored on a fixed eval each round. It opens when a variant row in Summary is clicked. What it renders is that round's `vN/change.patch`, the saved diff that serves as the record of what the round changed.